A spend limit increase request in the Claude API is always in one of three states. It is `"pending"`, `"approved"` or `"denied"`, and the approve and deny endpoints act on requests in the pending state. The three strings make up the full definition of one type, `SpendLimitIncreaseRequestStatus`, which appears as a field type like this:

```
status: SpendLimitIncreaseRequestStatus
```